**Can one shared patch move our Claude Opus 5, Opus 4.8, Opus 4.7, and Sonnet 5 services to Claude Opus 5.6?**

A common patch covers a good share of the work. All four need these changes:

- Remove the `disabled` thinking type.
- Change forced tool use to `auto`.
- Move computer use to the toolset, and update the agent loop.
- Set the effort level explicitly.
- Cap each batch request at 128,000 output tokens.

Add two branches. The Claude Opus 5 service also needs a check of requests that ask for fast mode. The Claude Opus 4.8, Claude Opus 4.7, and Claude Sonnet 5 services, if they use the advisor tool, must name a supported advisor and expect its advice to come back encrypted.